Amazon Bedrock, Google Cloud's Agent Platform, and Microsoft Foundry are the examples of cloud providers that Anthropic named when it widened access to an experimental Claude Code feature. Using the feature through such providers requires version 2.1.331 or later. The news came on December 10, as an update added to the changelog entry originally dated November 12, 2026. The opt-in feature concerned, in which Claude writes JavaScript that makes several tool calls in one step, is Code Mode.